**Q: Here's my plan for a Claude Code plugin: keep a command in `./commands`, then add one with the same name in a custom directory so the newer one overrides it. Will that work?**

It won't, because name conflicts cause errors. Claude Code merges components from the default locations and from the custom paths listed in `.claude-plugin/plugin.json`, and the merge involves no overwriting. Components from all locations load, and every discovered component registers. A command in a custom directory such as `./experimental-commands` therefore joins the ones in `./commands` and cannot take the place of any of them. To keep both versions in the plugin, give them different names.